**One heavy user on our design team burns through Claude fast. With a group spend limit in Claude Enterprise, can she use it all up and lock out her teammates?**

No, because there is no shared pot to drain. A group spend limit in Claude Enterprise is a per-member default, not a pooled group budget. Each member who inherits it is gated against their own spend. If the design group's limit is $200, the heavy user is measured against $200 using only her own spend, and each teammate who inherits the limit is measured against $200 separately. In the Spend Limits API, members who inherit a group limit show `rbac_group` as the `source` of their effective spend limit.